# What the Usage and Cost Analytics API reports

The Usage and Cost Analytics API is a beta part of Claude Platform that reports an organization's historical token usage and cost. You choose the dimensions for the breakdown, such as model, workspace, API key, or the user or service account behind each request. Anyone who has looked at the Usage and Cost pages of the Claude Console will recognize the data, because for Claude Console organizations the API returns similar figures.

Two endpoints divide the work:

| Endpoint | What it reports |
|---|---|
| `GET /v1/organizations/analytics/usage` | Token counts and request counts |
| `GET /v1/organizations/analytics/cost` | Cost in USD |

Three jobs come up often. The first is attributing spend, which means splitting cost and tokens by workspace, API key, model, service tier, or the identity that made each request. The second is finding top consumers: results can be ranked by tokens, requests, or cost, which answers a question such as "which API keys spend the most this month?" The third is building time series, where results are split into daily, hourly, or per-minute buckets for dashboards and finance reports.

Claude Console organizations and Claude Enterprise organizations use identical endpoints, parameters, and response fields, so a single integration serves either type. Enterprise organizations have one further option, a breakdown of cost and token usage by claude.ai project and project tag, which supports charging spend back to projects.

While the API is in beta, each request must carry the header `anthropic-beta: analytics-usage-cost-2026-08-24` together with an `anthropic-version` header. The SDK and the `ant` CLI add both for you.